**handoff.md from Default Attack Surface Reduction: who is it for, and what's in it?**

It is for stage 2 of the attack-surface-analysis pipeline in the Claude Security plugin for Claude Code, and stage 1 writes it per the specification in the skill's `SKILL.md`. The file holds the pin (the reference from the starting instructions that reachability claims are relative to), the entry points, and what the default configuration actually enables. It lists the confirmed candidates, one line each, with their axis movement, meaning how a gate shifts the code, for example from default-reachable to explicit opt-in. The gates themselves, `regression.patch` (the regression suite for default functionality), summary numbers and open items complete it.